Cutting off one departing developer and cutting off everyone are separate actions for Claude Code on Claude Platform. To end one person's key, remove them from the organization or from the Claude Code workspace; unlike a workspace key, their Claude Code key then ceases to work. The action to treat with caution is the one that leaves the entire organization unable to sign in to Claude Code through Console billing, namely archiving the Claude Code workspace.